**Q: My script can spot a dangerous command. How do I tell Claude Code not to run it, and will Claude know why?**

Have your `PreToolUse` hook, which runs before the tool call executes, print a deny decision as JSON on stdout:

```json
{
  "hookSpecificOutput": {
    "hookEventName": "PreToolUse",
    "permissionDecision": "deny",
    "permissionDecisionReason": "Destructive command blocked by hook"
  }
}
```

All three fields sit inside `hookSpecificOutput`. `hookEventName` names the event, `permissionDecision` set to `"deny"` is the verdict, and `permissionDecisionReason` holds the explanation. Claude Code parses this output and stops the tool call, so a command like `rm -rf /tmp/build` never executes. Claude does learn why, because Claude Code shows it the reason text you supplied.